A freelance web developer works with an AI assistant on three client sites and finds that, by Thursday, the assistant has no idea what was agreed on Monday. She wants something like the ticket board she used at her last agency, but built for the assistant to operate.

Saga — Project Tracker for AI Agents, a plugin listed in the Claude marketplace, is aimed at this problem. Its listing describes it as "a Jira-like project tracker MCP server for AI agents", meaning a server that exposes tracking tools an agent can call. According to the listing, it is backed by SQLite, scoped per project, and has a full hierarchy and activity logging, "so LLMs never lose track." Per-project scoping suits her three clients, since each site is tracked as its own project. She can get it through the "Add to Claude" link on the plugin's marketplace page.